**What counts as a successful organization webhook delivery**

A `2xx` status is the only response that Anthropic accepts as success from an organization webhook endpoint, the URL that receives events about your organization (Claude API, beta). Any code in the `2xx` range works, provided it comes back within 5 seconds. Every other response is recorded as a failed attempt, and so is getting no response at all. Slow work belongs after the response has been returned.